**Claude Enterprise admins can't be removed by API**

Claude Enterprise organization admins are removed in claude.ai organization settings, at https://claude.ai/admin-settings. The Admin API doesn't support removing them, although its members endpoints do apply to Enterprise organizations, which call them with an Enterprise Admin API key. Claude Console organizations differ on this point: there the Admin API can remove an admin with the right credential, apart from a few organizations where the request returns a 400 error with any credential.